**Symptoms of a beta header that never arrived**

Proxies and libraries can strip a header between your code and the Claude API. If that happens to `anthropic-beta: thinking-binding-controls-2026-08-01` on a preserved-thinking model like `claude-sonnet-5-6`, either of two messages reveals it. The "bound to a different conversation" error may keep appending "That setting requires the `thinking-binding-controls-2026-08-01` value in the `anthropic-beta` header.", which it includes whenever the header is absent. Alternatively, a different error appears, one that can also mean thinking is turned off. Its text ends with `block_binding: Extra inputs are not permitted`.